**Shared input fields of Claude Agent SDK hooks**

`session_id`, `cwd` and `hook_event_name` are present on the input data of every Claude Agent SDK hook, whatever the event and in both Python and TypeScript. Input data is the first argument passed to a hook callback. Two more fields, `agent_id` and `agent_type`, are added under a condition: the hook is on a tool call, and it fires inside a subagent.

```python
async def log_event(input_data, tool_use_id, context):
    print(input_data["session_id"], input_data["cwd"], input_data["hook_event_name"])
    return {}
```